Before handing a fresh secret to Claude Tag, confirm where it will be used. The replacement takes on the hosts and settings already stored on the credential, any token endpoint included, and another person may have edited those without your knowledge. This applies to credentials in a Claude Tag Bundle, which Claude relies on to call outside services from Slack. The safeguard is to read the credential by its ID with the Claude Tag API (beta, for Claude Enterprise organizations only), review those values, and send the rotation afterward.